A game developer opens her terminal and finds that Claude Code wants her to log in again. She remembers that an administrator logged her out of Claude that morning, after she misplaced her phone, but she had assumed that her coding tool would carry on.

The administrator had called Sign Out User from the Claude API beta reference:

```
POST /v1/organizations/users/{user_id}/sign_out
```

Besides ending sign-in sessions and removing trusted devices, this endpoint ends the OAuth tokens issued to the member for this organization. With those tokens ended, apps such as Claude Code must sign in again. The prompt is therefore the expected result of the call. Sign Out User does not remove a member from the organization, so the developer still belongs to it and needs to sign in to Claude Code once more.